Break-even for cache duration on Claude Fable 5.1 was 3.1% of turns paused: at that share, the 5-minute and 1-hour prompt cache settings cost the same. Anthropic reached the figure in runs on August 23 and 26, 2026, using a 20-issue triage job with `max_tokens` set to 4,096. Each cost was calculated from the `usage` fields of the responses at list prices. The number describes that model and that job.